# Worked example: choosing columns to store a Safety Case

Noor is laying out a database table for results from Anthropic's Safety Cases API, a beta part of the Compliance API. A Safety Case is flagged activity that Anthropic asks her organization to review. She starts from one element of a list response's `data` array, which sits beside `next_page`:

```json
{
  "type": "compliance_review_case",
  "id": "rvc_01Hq3Zt8KpWv5NcR2yLbXs7D",
  "organization_id": "abcdef01-2345-6789-abcd-ef0123456789",
  "status": { "type": "open" },
  "created_at": "2026-11-23T18:42:07.106255Z",
  "updated_at": "2026-11-23T18:42:07.106255Z",
  "workspace_id": "wrkspc_01AbCdEfGhJkLmNpQrStUvWx",
  "policy_categories": ["cyber"],
  "enforcement_action": null,
  "transcripts": [
    { "item_id": "msg_01XFDUDYJgAACzvnptvVoYEL", "user_profile_id": null }
  ]
}
```

**Primary key.** She picks `id` and overwrites on conflict. The list includes Safety Cases slightly older than the `updated_at[gte]` time she sends, and it returns one again when it closes or gets a Safety Notice, so plain inserts would create duplicates.

**Open-ended values.** `policy_categories`, the `enforcement_action` type and the close reason become unconstrained columns rather than fixed enumerations. Anthropic can add values to all three and can add whole fields, and her loader has to accept what it hasn't seen.

**Child table.** Every `transcripts` entry becomes a row with `item_id` and a nullable `user_profile_id`. The API gives `null` in two situations: there is no profile ID, or the message is more than 28 days old. A Safety Case file, the version that Anthropic can write to a customer's bucket, omits the key when there is none, so she treats a missing key as empty.

**Second table.** Safety Notices, Anthropic's messages about Safety Cases or the organization, arrive as `compliance_review_notice` objects with IDs like `rvn_01Jt5Yw2MnQx8VbK4zRcHd6F`. They can repeat as well, so `id` is the key there too.

To refresh a single Safety Case row, she calls `GET /v1/compliance/review/cases/{case_id}`.